Who creates the database tables, and who hosts the database, when self-hosted Claude Managed Agents runs on Kubernetes? Hosting is up to you: PostgreSQL 16 or later, reachable from the cluster, stays outside both Helm charts in the release archive. The rest of the stack runs on the cluster through those two charts. One is `cma-sandboxes`. The other, which applies the schema and runs a Service fronting two servers in a namespace of the same name, is `cma-server`.